**Results that arrive midway through a task**

In agent work on the Claude API, some of what Claude needs shows up only after a tool has run. Reasoning done purely at the beginning of the response would come before any of those results exist. A supported model such as Claude Opus 5.6 has further opportunities: once a tool result comes back, it can think again, and it can do so after every result. The name for thinking at these later points is interleaved thinking.